A week after a Microsoft 365 update emptied his Claude history in PowerPoint on Windows, a sales trainer named Kofi has IT bring the old history back. Now the conversations from that in-between week are missing, and he asks the help desk whether they were erased.

They weren't. Claude for M365 reads one store at a time, and the Windows restore swaps stores by renaming and copying folders in `Default\IndexedDB`. While the swap is in place, the data is divided like this:

- The copied-in folders hold the earlier chats and skills, plus everything Kofi creates from now on.
- The renamed folders ending in `.bak` hold the chats and skills he created between the update and the swap.

His in-between week sits in the `.bak` folders, unlisted. Undoing the swap brings it back but takes the copied-in store out of the add-in.